A control identifier in claude.ai Security posture is the machine-style name of a control, meaning one recommended setting or practice. The control for single sign-on, for example, has the identifier `sso_enabled`. Identifiers do not vary by organization: a given control carries the same one everywhere. Each control has a display name as well, separate from its identifier.